Late one evening, a banker receives two AI-produced valuations. One shows every step but lands on a wrong number; the other gives a plausible number with no workings. He wonders which is more useful.

Rogo, which operates an AI platform for investment banks and other financial firms, takes a clear position. In Anthropic's article "How to evaluate new models," Alex Wang, Applied AI at Rogo, said: "A wrong answer with a clean derivation gets fixed in a minute, while a right answer with no derivation cannot be trusted and so cannot be used." Rogo's benchmark of finance research tasks, BigFinance Bench, reflects this view. It scores each step of a task, using an average of 17 weighted criteria per task, which gives Rogo a clearer picture of a model's actual performance. By Wang's reasoning, the banker can fix the first valuation and cannot use the second.